**Does the Anthropic C# SDK cover Foundry?**

*I was under the impression that Anthropic's C# SDK has provider packages for Bedrock and Vertex AI and nothing else. Am I out of luck on Foundry?*

No, that list is incomplete. The Anthropic C# SDK has a Foundry provider package, named `Anthropic.Foundry`. It is one of five provider packages in the anthropics/anthropic-sdk-csharp workspace. The other four are `Anthropic.Bedrock` for Bedrock, `Anthropic.Vertex` for Vertex AI, `Anthropic.Aws` for AWS and `Anthropic.GoogleCloud` for Google Cloud.

`Anthropic.Foundry` is its own package, apart from the core SDK package `Anthropic`. To see what changed between its versions, read the `Anthropic.Foundry` changelog, since each package in the workspace keeps its own.